Every request from a language-learning reader started failing with a 400 after its developer edited the site filter. Hoping to catch several similarly named news sites at once, he had typed `ex*.com` into the list.

Domain filters for Claude's server tools (`allowed_domains` and `blocked_domains`) accept the wildcard `*` only in the path after the domain. Patterns such as `ex*.com` and `*.example.com` put it in the domain itself and are invalid; the Claude API rejects badly formed domains at request time with a 400 `invalid_request_error`. Valid forms are `example.com/*` and `example.com/*/articles`:

```json
{
  "type": "web_search_20250305",
  "name": "web_search",
  "allowed_domains": ["example.com/*/articles"]
}
```

He needs to spell out each site as its own entry. No wildcard is needed for subdomains, since `example.com` already includes them. Entries with a path help web search only; web fetch never matches them.